# Design note: one shared annotation set for two read-only Ruby MCP tools

**Context.** The Ruby weather server in the Model Context Protocol (MCP) tutorial exposes `get_alerts` and `get_forecast`. Each tool only reads data, and the data comes from an outside service, the National Weather Service (NWS) API. Annotations are hints about a tool's behavior that a server passes to the host application.

**Decision.** Since the two tools behave alike, one frozen constant describes both:

```ruby
WEATHER_TOOL_ANNOTATIONS = {
  read_only_hint: true,
  destructive_hint: false,
  idempotent_hint: true,
  open_world_hint: true
}.freeze
```

A tool class applies it next to its other class-level declarations, which include `tool_name`, `title`, `description` and `input_schema`:

```ruby
class GetAlerts < MCP::Tool
  tool_name "get_alerts"
  title "Get Weather Alerts"
  description "Get weather alerts for a US state."
  annotations(**WEATHER_TOOL_ANNOTATIONS)
  # input_schema and the remaining code follow
end
```

**Why all four keys are written out.** The `mcp` gem, which is the Ruby MCP SDK, always sends all four hints. Its defaults are destructive and not idempotent, which fits a tool that writes. Those defaults would misdescribe a weather lookup, so a read-only tool sets each hint explicitly.

**What it buys.** A host that learns a tool only reads data, and reads it from an outside service, can act on that. It might, for example, run the tool without asking the user to confirm each call.

**Limit.** An annotation is a hint and guarantees nothing. A host should rely on annotations only when they come from a server that it trusts.